Every Monday, a freelance grant writer named Tobias opens a new conversation with Claude and retypes the same background: how he likes proposals organized, the steps he follows, and what he knows about arts funding. He is tired of the repetition and wonders whether he can explain it a single time.

Anthropic's "Complete Guide to Building Skills for Claude" addresses this problem with skills, which are sets of instructions packaged as simple folders that teach Claude specific tasks or workflows. The guide calls them "one of the most powerful ways to customize Claude for your specific needs." Its reasoning is that a user no longer has to re-explain preferences, processes and domain expertise in every conversation. In the guide's words, skills "let you teach Claude once and benefit every time." Tobias would move his Monday preamble into a skill's instructions.